The pull request merged on Tuesday. Claude Code had written the changes that tag each music school's calls from a lesson-planning app, review passed, and yet the outgoing Claude API requests still carry no customer tag.

The tag is a user profile ID, the opaque `uprof_` value that lets Anthropic attribute a request to one end customer. The team generated the code with this subcommand of the Claude API skill bundled with Claude Code:

```text
/claude-api user-profiles
```

Code produced this way doesn't send user profile IDs until a setting is turned on. The subcommand names that setting in its final report, so the report is the place to look. The team finds the setting there, turns it on, and then checks that each music school's requests carry its ID.